SEP-2148's escalation matrix, part of the Model Context Protocol (MCP) Contributor Ladder created on 2026-01-15, covers disagreements that involve role-holders. A disagreement with a Working Group Lead, with an Interest Group Facilitator, or with a Maintainer's decision escalates first to a Core Maintainer and second to a Lead Maintainer, on a timeline of 7 business days. A Core Maintainer disagreement goes to the Lead Maintainer, has no second escalation, and carries a timeline of 10 business days.